Every attachment fails in a font foundry's new agent, which is meant to send specimen sheets to type-showcase sites. The developer has checked the obvious things. The driver implements `file_upload`, the member is enabled in `configs`, a `confirm` approval callable is in place, and the files exist on disk.

The missing piece is the file policy. In the beta browser toolset of the Anthropic Python and TypeScript SDKs, enabling the member does not by itself permit any file. When no `file_policy` (TypeScript: `filePolicy`) is passed, the SDK refuses every upload that gives a path or a document ID.

Passing a `BetaLocalFilePolicy` in Python, or a `BetaNodeFilePolicy` in TypeScript, fixes it. Set `upload_roots` (TypeScript: `uploadRoots`) to one directory containing just the specimen sheets. Those shipped policies protect only a browser that shares the SDK process's filesystem.